**Q: If I bring up network lockdown or approval gates during the launch-your-agent interview, they get written down for later and aren't built into the first version. Have I understood that correctly?**

Yes. Anthropic's launch-your-agent skill for Claude Code settles only two boundaries in v0, the first launched version of your Claude Managed Agent: the iteration bound (`max_iterations`) and behavioral never-dos, which become lines in the `system` prompt. It classifies every other boundary concern a founder raises at that point as "hardening, not v0". Each one is recorded under Next directions, the plan for later versions, together with the exact mechanism that addresses it, so you can apply it yourself after the session. A request for confirmation before commands run, for example, is logged with the `always_ask` permission policy.